Two requests to Claude Haiku 5.5 through the Messages API, one with no token-spending setting and one with `output_config={"effort": "medium"}` in Python, behave identically. The reason is that `medium` is that model's default effort level, as it is for Claude Opus 5.6, Claude Opus 5.5 and Claude Sonnet 5.6. Outside those four, any model that supports the effort parameter falls back to `high`, so on those models an explicit `high` is the value that matches leaving effort unset.